**Q: If Claude builds me a dashboard, I assume I just have to trust the numbers, with no way to check them?**

You can check them. In Claude Dashboards, which Anthropic announced in beta on October 8, 2026, clicking any number shows the query behind it, and you can also ask Claude to explain it. Each chart shows when its data was last refreshed, so you can tell how recent a figure is. Anthropic says Dashboards work well for quick, exploratory questions, such as how this week's signups compare with last month's. For a question like that, you can read the result, open the query that produced it, and look at the refresh time on the chart.